**My plan: call `param.SetJSON` to load a template request, then overwrite `Messages` per user before sending it to Claude from Go. Any catch?**

That plan won't work as written. Once `param.SetJSON` (available in the Anthropic Go SDK from v1.20.0) attaches raw JSON to a `MessageNewParams` value, the SDK sends that JSON in place of the struct's body fields, even if you change one afterward. With `b` as the template bytes:

```go
param.SetJSON(b, &params)

params.Messages = []anthropic.MessageParam{
	anthropic.NewUserMessage(anthropic.NewTextBlock("hello")),
} // not sent; the JSON in b is
```

Every user's request would carry the template's messages. The struct's fields, filled earlier by `UnmarshalJSON`, are there for your code to read, while the request body comes from the attached JSON.